Claude neither requests nor sees a bank password when someone links an account in Personal Finance, its US-only beta for Pro, Max, and Ultra subscribers. The reason is that authentication runs through Plaid, a network connecting apps with banks. Making that connection is itself the grant of permission for certain account data to be shared with Claude. To end the access later, there are two routes: unlink the bank in Personal Finance, or go to my.plaid.com and disconnect Claude there.